# A note to a lab colleague about a Claude Academy course

You asked how to get past one-off questions to Claude, and how to tell whether a newly released model is any better for our work. Claude Academy has a course that covers both. It is called AI Fluency for Scientists, it is in beta, and it is a structured program on approaching scientific work in an AI-fluent way. Expect 40 lessons and about 3 hours. There is no completion badge at the end.

Three abilities are promised, and they seem relevant to us:

- **Checkable answers.** You learn to ask so that the code, the assumptions and the sources are shown, which lets you verify what you receive.
- **Delegation with a test.** You learn to hand off a whole workflow and then to test whether you can trust the result.
- **Help without handing over data.** You learn to get help analyzing sensitive data without sharing the data itself.

On your second question, the course recommends building your own benchmark instead of leaning on public scores. Its reasoning is that new models come out often and their public scores say little about your own work. A personal benchmark is a repeatable way to measure whether AI is improving at the tasks you care about, and the course also has you decide in advance what you will do when it does. With the benchmark in place, you can tell in minutes whether a new model is better at your work.